A plugin used by the sales team at Viktor's company brings its own server for a ticketing system. Viktor, who runs the company's third-party (3P) deployment of Claude Desktop, wants to decide which of that server's tools may run. He does not want to copy the plugin's launch details into his configuration and keep them in sync.

Claude Desktop v2.110.0 (2026-09-15) allowed exactly this for 3P deployments. An entry in `managedMcpServers` can use `transport: "policy-only"` to set tool permissions for an MCP (Model Context Protocol) server that a plugin provides, without declaring how to launch it. Viktor adds a `managedMcpServers` entry for the plugin's server, gives it `transport: "policy-only"`, and sets the tool permissions there. The plugin goes on providing the server, and his entry carries only the policy.